Replacing, clearing, or keeping a Claude Tag Bundle's instructions all depend on one value in the JSON body. Sending text swaps it in without trimming, sending `""` or `null` wipes the instructions, and omitting the value keeps them as they are. That value is `instructions`, spelled `Instructions` in C# and Go, on the Update Bundle request of the beta Claude Tag API for Claude Enterprise organizations.

```json
{"instructions": "Link the ticket in every reply."}
```